The producer of a history podcast asked its developer to put "the best model money can buy" behind the tool that compiles background dossiers. That pointed to Claude Fable 5.2, the frontier model on Claude Platform.

A higher price doesn't always buy quality. On the 44 tasks of the DeepResearch Bench II research benchmark that Anthropic scored for every model, at default effort on the Messages API, Fable 5.2 cost 4.3 times as much as Claude Sonnet 5.5 for no measurable gain in score. It cost 2.9 times as much as Claude Opus 5.5 and scored 1.9 points lower. Against Claude Fable 5.1, it cost 20% to 61% less at each effort level and scored 4.7 to 7.0 points lower.

The developer measures instead: past episode topics, each model, score against cost per dossier. Fable 5.2's data retention requirements get checked first.